A game developer has written two folders of instructions for Claude Code, Anthropic's coding agent. One describes how he likes his own commit notes written. The other describes the asset naming rules of a single game. He isn't sure where each folder belongs.

Both folders are Agent Skills: collections of instructions, scripts and resources built around a SKILL.md file. Creating a skill includes installing the folder where the agent can find it, and Claude Code has two locations for this:

```
~/.claude/skills/    (personal)
.claude/skills/      (project)
```

The commit-notes folder is a personal skill, so he places it in `~/.claude/skills/`. The asset-naming folder belongs to one game, so it is a project skill and goes in `.claude/skills/`. Anthropic's guide "Use Skills in Claude Code" has more detail. After installing both, he tests each on real tasks.